A founder is preparing slides for a talk about her company's new hardware and wants a look that is bold and modern, with colors that stand sharply apart. She does not want to assemble a style from nothing.

One ready-made option is Tech Innovation, a theme defined in the theme-factory skill in Anthropic's anthropics/skills repository on GitHub. Skills are folders of instructions, scripts and resources that Claude loads dynamically to improve performance on specialized tasks. The theme describes itself as "A bold and modern theme with high-contrast colors perfect for cutting-edge technology presentations," which matches what she is after.

To read its definition, she opens this file in the repository:

```
skills/theme-factory/themes/tech-innovation.md
```

It lists the theme's color palette, its typography and the kinds of content it is best used for.